If you hid a login option behind a tester-only cookie while trying out sign-up from your connector (beta), lift that restriction once the OAuth app is open to any Claude user and before submitting for review. Someone who creates an account with **Continue with Claude** and later comes back to your product depends on that option to get in. The element to reveal is the Claude sign-in button on your login page.